# How to Set Up Authentication Variables for the Zoom Plugin's Scribe Skill

The Zoom plugin is a partner-built Claude plugin in Anthropic's `knowledge-work-plugins` GitHub repository, made for planning, building and debugging Zoom integrations. Its scribe skill includes an environment-variable reference, and these steps follow that reference for authentication and basic app settings.

**Step 1: Collect the Build-platform credentials.** Open the Zoom developer portal and go to the Build app credential page. Both values needed for authentication are found there.

**Step 2: Set the two required variables.** Authentication uses a JWT (JSON Web Token), a signed token that carries named fields called claims. `ZOOM_API_KEY` holds the Build-platform issuer key, which goes in the token's `iss` claim. `ZOOM_API_SECRET` holds the Build-platform signing secret used for `HS256` JWT generation. The reference marks both as required.

```bash
export ZOOM_API_KEY="your_build_platform_issuer_key"
export ZOOM_API_SECRET="your_build_platform_signing_secret"
```

Replace the quoted text with the real values from the portal.

**Step 3: Check for leftover placeholders.** The reference gives this warning: "Do not treat shell placeholders such as `${ZOOM_API_KEY}` as valid configured values." If a variable contains that literal text instead of a key, treat it as not yet configured and return to Step 1.

**Step 4: Add the optional app settings if they are wanted.** Two common app variables are listed, and neither is required. `PORT` sets the local server port. `LANGUAGE` sets the default language code, with `en-US` given as the example.

```bash
export LANGUAGE="en-US"
```

After these steps the two mandatory JWT variables hold real credentials, and any optional app settings are in place.